A developer may want Claude to issue several tool calls within one turn. A batch tool, used as a meta-pattern, is a way to encourage this parallel calling. The Claude Cookbook demonstrates the pattern in a recipe that Anthropic authored in March 2025, under the title "Encouraging parallel tool calls with a batch tool."